To audit its customer table, an event-ticketing company wrote a script that sends a one-line prompt for each venue's stored ID and marks the row "verified" when Claude answers. The script runs against Amazon Bedrock and Claude Models on Google Cloud (Google managed), and every row passed.

The stored values are user profile IDs, which attribute requests to end customers. On these two platforms, the script proves less than it seems. Both reject a malformed ID with a `400` (Bedrock does so on the requests that can carry an ID), but a successful response doesn't confirm that the ID matches one of your user profiles. An ID with a valid shape from a stale row could pass unnoticed. The audit should instead compare the table with the profiles the company actually created in the Anthropic organization that holds them.